A retention policy, set for an organization, is one of the things that can delete a chat from the Claude Compliance API. Reads of such a chat return 404 `not_found_error` with the message `Chat conversation not found`. The Activity Feed, however, records no `claude_chat_deleted` activity for a chat that the retention policy deleted. A reconciliation that relies only on delete activities will miss these removals, even though the chats can no longer be read.